`--agent-proxy-url` can be named in a `[runner:error]` line of a runner's log during setup of Claude Code's self-hosted Agent Proxy. When that line says to remove `--agent-proxy-url` and sessions stay queued, the action is to contact your Anthropic account team. As with any setup error, keep the proxy and its rules in place in the meantime.